**Q: We use four Console workspaces. With MCP tunnels being per workspace, that gives us 40 tunnels in total, correct?**

The limit is counted per organization, so the total is 10 active tunnels, however many workspaces you have. Workspace scoping decides where a tunnel belongs, not how many you get.

Each MCP tunnel (a Claude Platform research preview feature that routes traffic to MCP servers in your private network) belongs to one workspace: the one selected in the Claude Console when you create it. Choose it in the workspace picker in the sidebar, and create the tunnel from the **MCP tunnels** page at `platform.claude.com/workspaces/default/resources/mcp-tunnels`. With four workspaces you could, for example, place two tunnels in each and still have two of the 10 left.